# Decision guide: fix the browser or replace the plugin server in Claude Desktop on 3P?

Users of Claude Desktop on 3P (third-party) can't get connected to a remote MCP server that a plugin provides. The message that they see tells the administrator which route to consider.

**The message is "Sign-in for `<server-name>` timed out."** The `claude://` link didn't reach the app within five minutes, so look for what blocked it. The browser is one candidate. In Microsoft Edge, for example, a `URLBlocklist` entry such as `claude://*` blocks the link. An `AutoLaunchProtocolsFromOrigins` entry that names the protocol `claude` and the authorization server's origin has Edge open the link without asking the user. The authorization server's consent page is another candidate.

**The message asks to "add the connector for your organization" or "set it up as a managed connector".** The administrator can replace the plugin server with an entry in `managedMcpServers`. Claude Desktop uses that entry instead when its `url` or name is the same as the plugin server's. Replacement is also the route for a server that can't meet the requirements for sign-in outside **Code**, such as support for dynamic client registration.

**What changes for users after replacement with `oauth`.** They open **Plugins**, look under **From your organization** for the entry's name, and click **Add** beside it. A single sign-in then serves tasks, chats, and Code sessions.